Inheriting a weather dashboard project, a developer finds `TIMEOUT = 47` and `RETRIES = 5` at the top of a Python script that Claude uses to fetch data. Nobody remembers the reasons. The script ships in an Agent Skill, a `SKILL.md` instruction file with bundled resources.

Unexplained magic numbers like these are "voodoo constants" (Ousterhout's law), and Skill scripts should avoid them by justifying and documenting every configuration parameter. If the author does not know the right value, Claude cannot be expected to determine it. A self-documenting version records the reasoning beside each number:

```python
# HTTP requests typically complete within 30 seconds
# Longer timeout accounts for slow connections
REQUEST_TIMEOUT = 30

# Three retries balances reliability versus speed
# Most intermittent failures resolve by the second retry
MAX_RETRIES = 3
```

The comments explain why `REQUEST_TIMEOUT` is 30 and why `MAX_RETRIES` is 3.